`stopReason()`, reached through `event.asSessionStatusIdle()`, determines whether an idle event ends the Java tail loop that follows live events of a Claude Managed Agents session (beta). The loop breaks only when `isRequiresAction()` on that stop reason is false.

```java
if (event.isSessionStatusIdle()) {
    if (!event.asSessionStatusIdle().stopReason().isRequiresAction()) break;
}
```

A stop reason of `requires_action` means the session is waiting on the client, so streaming continues. The paused tool calls are not answered in this idle branch. Each one is answered at its own tool call event.